**I recognize most of the Claude Platform OAuth PAR parameters from other providers, but `connection_type`, `connection_auth_target` and `user_profile_id` are new to me. What do they do?**

They describe the connection you ask for in the pushed authorization request (PAR) of Claude Platform OAuth, which is in beta.

* `connection_type` takes the value `organization_shared`. An administrator approves the connection on behalf of a whole organization.
* `connection_auth_target` takes the value `platform`. Requests made on the connection route to the owner of the OAuth app.
* `user_profile_id` is the ID of a user profile that stands for the customer.

That profile lives in your own organization, and it must not be archived.